An inference provider is where a self-hosted Claude Managed Agents server sends each model call. You configure it, and the default is the Claude API. The alternatives are Amazon Bedrock, Claude Models on Google Cloud (Google managed), Microsoft Foundry, and your own model gateway. The other components run inside your network: your applications, the server, the server's database, and the workers that run an agent's tools.